If an agent in Claude Managed Agents was changed and no webhook arrived, check whether the change created a new version. Updates that produce no new version trigger no update notification. Publishing a version is the one thing that fires `agent.updated`, which makes that type a signal for version releases and not a record of all edits. The rest of an agent's life is covered by three more types: creation by `agent.created`, archival by `agent.archived` and permanent deletion by `agent.deleted`.